`managedMcpServers`, a managed-only setting in Claude Code v2.1.259 or later, is an object keyed by server name. Each entry uses the `.mcp.json` shape for an `http` or `sse` MCP server. A `url` beginning with `https://` is required, while `headers`, `oauth` and the other HTTP and SSE options are optional. Claude Code drops any entry that fails validation. The key is unset by default, so managed settings provide no servers.

```json
{
  "managedMcpServers": {
    "search": {
      "type": "http",
      "url": "https://search.example.com/mcp"
    }
  }
}
```